**How to set up centralized management for Claude Enterprise**

Centralized management, which Anthropic announced as generally available on November 5, 2026, gives a parent organization its own admin console at admin.claude.com. A parent organization represents a company across its Claude Enterprise and Claude Platform organizations.

**Before starting.** Setup can't be undone, so Anthropic advises identifying the parent organization admins first. The console adds two roles. Parent organization owners can manage everything at the parent level, including who holds the owner and admin roles. Parent organization admins can manage everything except those role assignments.

**Setup steps:**

1. An admin of any organization under the parent goes to admin.claude.com.
2. That admin proposes the parent organization admins.
3. Admins of the other organizations review the proposal and approve it.
4. The last approval completes setup.

**After setup.** The console shows every organization under the parent in one place. Admins manage company-wide settings there once, instead of from individual organization settings. Those settings include single sign-on, directory sync (SCIM), domain verification, groups, and Compliance API keys.

**Connecting identity providers.** A company is not limited to one identity provider. It can connect several, and each has its own single sign-on and SCIM configuration. This arrangement lets an acquired company keep the provider it already uses, and it lets a team move to a new provider one domain at a time.